Elena teaches under a state framework, and the lookup for the standard that precedes hers comes back empty. She still needs to know exactly which earlier skill to rebuild for her below-level group.

The second step of the prerequisite fallback chain in Anthropic's `k12-lesson-differentiation` math reference, called partial match, handles her case. Claude takes the closest Common Core (CCSS) prerequisite standard or standards together with their learning components, which are the standard broken into smaller sub-skills. Because the teacher's framework has no exact equivalent, the standard is presented as a CCSS proxy, a stand-in and not her state's own standard. Claude then uses the learning components to pick the specific prior sub-skill that the Below-tier scaffold builds from. Elena's plan would therefore rest on one identified sub-skill. If no CCSS analog existed either, the chain would move on to a plain-language concept description.